**Q: What is MagicSchool, and how does Claude fit into it?**

MagicSchool is an AI copilot for K-12 educators and their students. It uses Claude, through the Claude Platform, for three main jobs: streamlining lesson planning, giving students personalized feedback, and creating engaging content for students. Anthropic's customer case study on the company files it under the education industry, with a "Beneficial Deployments" tag, and lists it as a small company located in North America. The product serves both sides of the classroom, since teachers use it for planning and prep work while students use it under their teachers' guidance.